`paused_at_step`, `waiting_on` and `gates_passed` track an inquiry's progress through Chain 1 (RFQ to quote) on the intake form of the claude-for-manufacturing plugin. `paused_at_step` is the step the inquiry is waiting at, or null while it runs. `waiting_on` is required when it is paused and says who or what, such as "estimator: Gate 2". `gates_passed` is required but may be empty; each entry has `gate` (1 to 4), `by` and `at`. A Gate 3 entry also names the `lines` and `revision` it covered, and covers nothing else.